Before launch, the engineer behind a data platform has to decide how hard Claude Opus 4.8 should work in two places. One is an agent that rewrites old database queries across a repository. The other explains to analysts why two revenue dashboards disagree, where a sloppy answer would mislead them.

The effort parameter, which trades intelligence against token spend, has a recommended setting for each. The query-rewriting agent should start at `xhigh` (extra high), the best setting on Claude Opus 4.8 for most coding and agentic use cases. The dashboard explainer is intelligence-sensitive, and for most such use cases `high` is the recommended minimum, since that level balances token usage and intelligence. From those starting points, the engineer can try other levels to tune token usage and intelligence further.